# How to get ready to migrate from Claude Enterprise to Claude Desktop on 3P

Claude Desktop on 3P is the Claude desktop app configured to run inference through a third-party provider instead of Anthropic-hosted models. Line up the following before you start the move from Claude Enterprise.

1. **Find an Owner or Primary Owner.** One of these roles in your Claude Enterprise organization has to take part. An organization export can be run only by the Primary Owner.
2. **Find a cloud admin.** You need an admin for the cloud account, project, or subscription where inference will run.
3. **Know who will process your data.** On Amazon Bedrock and Google Cloud, the cloud provider handles conversation data in the region or routing option you pick, and the app sends no user data, prompts, or completions to Anthropic. On Microsoft Foundry, Anthropic operates the Claude models as an independent processor for Microsoft. Check each model you plan to use, since some add their own data retention and data sharing requirements.
4. **Pick a delivery method for settings.** Devices can receive their configuration from the Enterprise Admin Console, an MDM profile, or a bootstrap server.
5. **Update every device.** Install the latest Claude Desktop release. If a device is switching from an earlier third-party configuration to the Enterprise Admin Console, get it to 5.11492.0 or later before its user signs in, because older releases migrate fewer items. Session export requires 4.23118.0 or later on both devices.

Settings and version requirements change between releases, so confirm the current ones before you change a setting.